A personal planner app written in Python answers weather questions from the start and should gain calendar access only once the user asks about their schedule. The Claude Messages API supports this by adding an MCP connector server mid-conversation (beta). The call goes through `client.beta.messages.create` with two beta headers. An ordinary tool, `get_weather`, stays in `tools`, the server is listed in `mcp_servers`, and a system message holding a `tool_addition` block follows the user turn. The `mcp-client-2026-11-21` header can replace `mcp-client-2026-09-15`; send only one and check platform support.

```python
client = anthropic.Anthropic()

response = client.beta.messages.create(
    model="claude-opus-5-6",
    max_tokens=1024,
    betas=["inline-tools-2026-09-15", "mcp-client-2026-09-15"],
    mcp_servers=[
        {
            "type": "url",
            "url": "https://mcp.example.com/calendar",
            "name": "calendar",
            "authorization_token": "YOUR_TOKEN",
        },
    ],
    tools=[
        {
            "name": "get_weather",
            "description": "Get the current weather for a location.",
            "input_schema": {
                "type": "object",
                "properties": {
                    "location": {"type": "string", "description": "City name"},
                },
                "required": ["location"],
            },
        },
    ],
    messages=[
        {"role": "user", "content": "What is on my calendar tomorrow?"},
        {
            "role": "system",
            "content": [
                {
                    "type": "tool_addition",
                    "tool": {
                        "type": "tool_definition",
                        "definition": {
                            "type": "mcp_toolset",
                            "mcp_server_name": "calendar",
                        },
                    },
                },
            ],
        },
    ],
)
```